**Q: Can I pull the text of our organization instructions and our Claude Code managed settings out of the Compliance API's settings endpoint?**

Not the contents. The Claude Compliance API call `GET /v1/compliance/organizations/{organization_id}/settings` gives you one indicator for each. The boolean `organization_instructions_configured` (admin setting "Organization instructions") tells you whether the organization has saved instructions for Claude that apply to every member, but the instructions are not in the response. The integer `claude_code_managed_settings_version` (admin setting "Managed settings") gives the version number of the organization's Claude Code managed settings, again without the managed settings themselves.

```json
{"type": "integer", "name": "claude_code_managed_settings_version", "value": 3}
```

So the endpoint answers whether instructions exist and which version of managed settings the organization has, and nothing about what either one says.